"How Anthropic teams use Claude Code", published by Anthropic on July 24, 2025, concluded that Claude Code works best when teams focus on the human workflows it can augment. Anthropic said the most successful teams treated the tool "as a thought partner rather than a code generator". Those teams explored possibilities, prototyped rapidly, and shared discoveries across technical and non-technical users.